**"Served at once" for unpinned organization-owned plugins**

"Served at once" describes what normally happens to a version uploaded through the Claude Enterprise Plugins API when content scanning is on and the organization-owned plugin is unpinned (`served_version_pinned` is `false`). A version that a member or an administrator publishes into the plugin follows a different rule: it is both served and pinned when the publish goes through. Immediate serving carries a risk. Members can be left without the plugin while the new version's content scan runs, and also after that scan fails.